**Decision guide: is WorktreeCreate the right Claude Code hook?**

*Does the project use git, with no need to change how copies are made?* No hook is required. Claude Code creates isolated working copies with `git worktree` by default.

*Is the code in SVN, Perforce, Mercurial or another system?* Configure a WorktreeCreate hook, which replaces the git default. One consequence is that the CLI no longer processes `.worktreeinclude`, and the hook script becomes responsible for copying local files like `.env` into the new worktree.

*Will the hook cover the way worktrees get created?* It runs when Claude Code itself creates one, in cases such as these:

- a session started with `claude --worktree`
- Claude creating and switching into a worktree with the `EnterWorktree` tool
- a subagent using `isolation: "worktree"`
- a workflow running an agent in its own worktree
- a background session isolated in its own worktree
- `claude remote-control` in `worktree` mode starting a session in its own worktree

*Is the goal to control `git worktree add` commands that Claude runs in Bash?* WorktreeCreate doesn't run for those. Use `PreToolUse` with the `Bash` matcher, which can examine the command or block it.

*Should the hook live in a plugin or a settings file?* Pick a settings file if anyone launches with `--worktree` and `--tmux` together, because plugins load only after that worktree exists and a plugin's hook misses it. The version matters too: before v2.1.300, a plugin's WorktreeCreate hook didn't run even when `--worktree` was the only flag.